Hugging Face Skills, according to its listing in the Claude plugin marketplace, supports five kinds of machine learning work. Users can train and fine-tune language models using TRL with cloud GPU infrastructure, create and manage datasets with SQL-based querying, run model evaluations, track experiments, and publish research papers. The listing says that all of this can be done "without leaving Claude Code."